A lock on the tenant-level Config page in Claude for Government keeps the organizations in a tenant from changing a setting. Tenant administrators, who set and enforce product settings across every organization in their tenant, apply these locks. The page is at **Settings > Config** in the tenant view of the admin portal, where the administrator can also set tenant-wide defaults and preview how a change would affect each organization.